In Claude Tag, a Bundle keeps two lists of GitHub repositories. The first is the write access list, and Claude may both write to and read every repository on it, since write access includes reading. The second is the read-only list. A repository can't be covered by both lists of the same Bundle. Whatever the two lists grant takes effect wherever the Bundle is attached in Slack. The Claude Tag API, a beta for Claude Enterprise organizations only, can read and replace both lists.